**Matching accounts across your own apps won't work by identifier**

A company that ships a web dashboard and a desktop tool as separate OAuth apps can't join their user records on the identifier that Claude issues. With signing in with Claude (currently in beta), each app sees its own value for a given Claude account, constant inside that app and different everywhere else. Common ownership of the apps makes no difference. The identifier in question is the ID token's `sub` claim, which is pairwise.